The "Delete" option in Claude Cowork removes a task, and the user can use it at any time. There are two ways to reach it: click "⋮" next to the task, or select tasks in the Tasks list and click the trash icon. A deleted task disappears from the task history immediately. It is deleted from Anthropic's backend storage systems within 30 days, in line with Anthropic's data retention periods.